Once a browser action has failed, a Python loop that drives Claude's beta browser toolset without the tool runner stops handing that turn's calls to the driver. It builds the remaining answers by hand and moves on with `continue`. Each answer points at the unrun call, repeats its toolset name, carries the exact required sentence and is flagged as an error. The result is a plain `tool_result` dict appended to the turn's `results` list.

```python
if failed:
    results.append(
        {
            "type": "tool_result",
            "tool_use_id": call.id,
            "toolset_name": call.toolset_name,
            "content": "Not executed: an earlier action in this turn failed.",
            "is_error": True,
        }
    )
    continue
```